# Code Review: Provisioning Memory Stores on Amazon Bedrock

The change under review creates Managed Agents memory stores (named containers for agent memories) through the Claude API beta on Amazon Bedrock. It sends this body and afterwards looks stores up in a local table keyed by `name`:

```json
{
  "name": "Support\nNotes",
  "backend": null,
  "metadata": {"team": "support", "tier": 2}
}
```

**Comment 1, `name`.** The `\n` is a control character, and a store name can't contain those. Use `"Support Notes"`. The length must fall between 1 and 255 characters. Remember too that the agent sees this name in sessions that attach the store.

**Comment 2, the lookup table.** Keying on `name` is unsafe because names don't have to be unique, so a second "Support Notes" would collide in our table. Key on the returned `id`, which is unique. If we validate it, use `^memstore_(local_)?[0-9A-Za-z]{24}$`, and keep the optional `local_` group so that both forms pass.

**Comment 3, `backend`.** The author's note says null lets us "pick a backend later". It doesn't. Null and omission both mean `{"type": "managed"}`, and the backend can't be changed after create.

**Comment 4, `metadata`.** This is a map of strings, so `2` should be `"2"`. As more tags are added, stay within 16 pairs, 64 characters per key and 512 per value.

Suggested revision:

```json
{
  "name": "Support Notes",
  "backend": {"type": "managed"},
  "metadata": {"team": "support", "tier": "2"}
}
```